**Q: Someone told me Wondr Health had a clue people would open up to software before it ever built its AI coach. True?**

That is right. Before Wonda, Wondr Health's Claude-powered coaching layer, was built, the company already ran a Zendesk bot. That bot surfaced something Wondr had not expected: participants in its weight management program were anonymously asking questions that they wouldn't ask a human. Anthropic's case study describes this as highlighting an opportunity, and it pointed toward an AI coach. The pattern showed up again in testing, when evaluators told Wonda things they wouldn't tell a human coach.